Usage credits on the Claude Team plan let members keep working after they reach the usage limits included with their seat. The organization enables them and prepays for them. They work for members on all seat types, both Standard and Premium, and they cover continued use of Claude, Cowork and Claude Code.